**Comparison: three skills in AI Visibility - Automations.app and the line each one draws**

A brand can appear in an AI assistant's answer in several ways. It may be named, it may be recommended, or a linked source may be cited. The AI Visibility - Automations.app plugin, which its Claude marketplace listing on claude.com presents as 14 evidence-based skills for studying visibility across AI assistants, gives these cases separate skills. The descriptions below follow the listing.

| Skill | What it works on | The line it draws |
|---|---|---|
| `ai-visibility-entity-mentions` | Entity mentions, which it classifies | Shortlist inclusion versus incidental matches |
| `ai-visibility-answer-position` | Documented recommendation placement, which it classifies | No claim of a universal AI ranking |
| `ai-visibility-citation-map` | Visible citations and linked source domains, which it analyzes | Attribution, mention and actual support are kept separate |

Two of the three skills draw their line by sorting evidence into categories. `ai-visibility-entity-mentions` tells a name included in a shortlist from a name that matches only incidentally. `ai-visibility-citation-map` treats attribution, mention and actual support as three different findings, so a visible citation is not automatically counted as support.

The third skill draws its line by limiting the conclusion. `ai-visibility-answer-position` classifies where a recommendation was placed, provided the placement is documented, and it stops short of presenting that result as a ranking that holds for AI in general.

Mentions, recommendations and citations all appear among the areas that the listing says the plugin covers, alongside sampled AI answer visibility, prompt panels, competitive gaps, factual accuracy, variation and reporting.